"Not an official Anthropic product; no support or maintenance is implied" is the notice attached to one of the mods shared as-is in the claude-code-playground repository. The same mod's dependency table lists none, and its third-party notices entry also reads "None." That mod is Token Weather, the Claude Code plugin that shows how full the context window is with weather icons in the band above the prompt.